The roles that give Anthropic access to your Amazon S3 bucket for Enterprise Frontier Safeguards (EFS, in beta) can't encrypt or decrypt by calling AWS KMS directly. Two limits shape their key access. First, every KMS permission covers only the key that the setup file creates for that bucket. Second, encryption and decryption must pass through Amazon S3 in the bucket's region, because `kms:GenerateDataKey` and `kms:Decrypt` carry the `kms:ViaService` condition.